**Replacements for rewriting history**

Server-side context management, together with mid-conversation system messages, takes the place of client-side rewrites on Claude models with preserved thinking. The rewrites they replace are edits to earlier messages, rebuilt system prompts or tools, and summaries substituted for earlier turns. Avoiding those matters because any of them invalidates every later thinking block, the model's thinking carried in assistant turns, and can lead the Claude API to answer with a 400 error.